A small business owner who wants the same custom report to arrive on a fixed schedule, described once and never requested again, is served by one particular skill in Anthropic's Small Business plugin. That skill is `report-pack`. Its instructions for Claude are in the file `small-business/skills/report-pack/SKILL.md` of the public GitHub repository anthropics/knowledge-work-plugins.